A morning news-briefing assistant lets Claude fetch articles from the web and answer with references, then resends the whole conversation for follow-up questions. Having heard that Claude API version `2026-10-21` rejects some documents and citations, its developer starts writing a scrubber to strip both from Claude's past turns.

The scrubber isn't needed for that history. Under `2026-10-21`, `citations` on `text` blocks in `assistant` messages, such as Claude's earlier replies, are still accepted. A document nested inside another block, such as a web fetch tool result that Claude returned, is accepted too.

What returns a 400 error is a `document` block placed directly in an `assistant` message, so any document that isn't nested belongs in a `user` message. A non-empty `citations` array on a `text` block in a `user` message also fails. These rules apply to Messages requests, token counting and Message Batch requests alike.